**Q: Of all the benefits of modernizing code, which does Anthropic's playbook rank highest, and where would the money come from?**

Anthropic's Code Modernization Playbook puts financial gain first, saying, "Most significantly, code modernization can translate to financial gains." The wording is "can," so it describes a possible return. The playbook traces the savings to lower operational expenses, which come from two places: decreased maintenance costs and a reduced need for specialized expertise. With those expenses cut, the playbook says, teams that embrace code modernization can put more of their resources into innovating.